Is the project still a prototype? Does it have a tight limit on latency? Is the implementation sensitive to cost? Does it repeat a straightforward task at high volume? A yes to any of these describes a case where starting with Claude Haiku 5.5 on Claude Platform fits best. Iteration is quick, development costs are lower, and many common applications often need nothing more. Beginning with this faster, more cost-effective model is known as the efficiency-first approach.